Hana likes a tidy repository, so all written guidance for her logistics app lives in a `docs` folder. She pointed the automated reviewer at the rules stored there, and none of them show up in pull request comments.

Her root `REVIEW.md`, the file that gives Claude Code's Code Review its review-only instructions, contains this line:

```markdown
@docs/review-rules.md
```

Code Review doesn't include a path into a subdirectory. The one exception is a skill file, written as `.claude/skills/<folder>/SKILL.md`. Any other included file has to sit at the repository root, beside `REVIEW.md`:

```text
your-repo/
├── REVIEW.md
└── review-rules.md
```

Hana moves the file there, changes the line to `@review-rules.md`, and merges both changes. Code Review then puts the file's contents in place of the line, provided it reads `REVIEW.md` from a protected branch.